**Q: Switched to a Claude 4.7 model, now getting a 400. Request sets `budget_tokens`. Related?**

Yes. Claude 4.7 and later models return a 400 error when a Claude API request sets `budget_tokens`, the parameter from extended thinking. Remove it from any request aimed at those models. The replacement is adaptive thinking, with thinking depth controlled through effort. That move from extended thinking to adaptive thinking is the recommended configuration on Claude 4.6 and later models, and from Claude 4.7 onward the old budget parameter causes an outright error. Check shared request builders and defaults as well, since the parameter may be set somewhere other than the call you just changed.